The manager of a small sequencing facility starts several analysis jobs on Latch each week. He would like to look through the input data, start a job and check on its progress, all from a conversation with Claude.

The Latch MCP, offered through the LatchBio listing in the Claude marketplace, covers those three steps. It connects Latch to Claude and, according to the listing, allows users to browse data, start bioinformatics workflows and monitor workflow executions.

His routine lines up with those abilities in order. Browsing data lets him see what is there before he begins. Starting a workflow gets the job going. Monitoring executions, meaning the runs of a workflow, lets him follow it afterward. He connects the two by using the "Add to Claude" link on the LatchBio page.